contenta-cad is one of the two components of the 3D CAD Converter plugin in the Claude marketplace. Its listed job is to convert 3D CAD (computer-aided design) files and mesh files. It does this with the 3D CAD Converter CLI, meaning its command-line interface, and the name of that command-line tool is `cadconvert`.